**Claude Haiku 5.5 rates through the Batch API**

The Batch API applies a 50% discount to Claude Haiku 5.5 requests, and the discount covers input tokens and output tokens alike. For prompts up to 100,000 tokens, the base prices of $0.10 input and $0.50 output per million tokens become $0.05 and $0.25. For prompts over 100,000 tokens, $0.50 and $2.50 become $0.25 and $1.25.